**What has to be in place before a workload can get `org:admin` through a Claude federation rule?**

The rule's target must hold the admin role. In Workload Identity Federation (WIF), a rule with `oauth_scope: org:admin` must point at a service account whose `organization_role` is `admin`, so an account with the `developer` role does not qualify. Two related limits shape the setup. The `admin` role can be assigned with an interactive token from your own login or in the Claude Console, but never with a federated token. The rule itself must be created in the Console, because OAuth callers of the Admin API can create only rules scoped `workspace:developer` or `workspace:inference`.